# How to Collect and Keep Message Batch Results

The Message Batches API on Claude Platform runs Messages API requests asynchronously, so answers are fetched later instead of returned on submission. These steps cover the life of a batch after it is sent.

**1. Submit, then poll.** The system builds a Message Batch from your requests and processes each one independently. Your code polls the batch status and retrieves results after processing has ended for every request.

**2. Plan around the clock.** Expect most batches to be done in under 1 hour. Access to results opens at the earlier of two moments: all messages completing, or the 24-hour mark. Batches whose processing is not complete within 24 hours expire.

**3. Look in the right Workspace.** Batches are scoped to a Workspace in the Claude Console. A request can view every batch created in the Workspace that it runs in, along with the results of those batches. Run your retrieval job in the Workspace where the batch was created.

**4. Download within 29 days.** The window is counted from the creation of the batch, not from its completion. Once it closes, the batch itself remains viewable, but its results can no longer be downloaded. Copy anything you want to keep into your own storage before then.

**5. Know the retention status.** Asynchronous processing needs stored data, and that data is retained for 29 days. For this reason the Message Batches API is not eligible for zero data retention (ZDR).